**Just got access to Claude Code. What should I do in my first week so I actually stick with it?**

Two habits matter early on. First, begin in plan mode for anything that touches multiple files. Plan mode is the permission mode in which Claude proposes a change and you approve it before anything is modified. Press Shift+Tab until you see "plan", then describe the work.

Second, run `/init` early:

```
/init
```

It has Claude read your project, and the reason to do it soon is that context compounds. These two belong to a set of four recommended habits; the other two are reviewing diffs before you commit and verifying changes that touch critical paths.